**Q: I remember being able to send my answers along with the poll, putting `inputResponses` on `tasks/get`. Is that still how MCP tasks work?**

That came from earlier drafts of the redesign, and SEP-2663 (the MCP Tasks Extension proposal, created 2026-04-27) dropped it. Submitting responses and reading the new state in one round trip had three costs. A retried `tasks/get` could submit the same responses again, so the read was not idempotent. The read path would have had to adopt the eventual-consistency model of the write. Intermediaries that cache or deduplicate reads would also have had a harder job.

In the accepted design, `tasks/get` only reads and writes go through `tasks/update`. The proposal is Final and preserved as a historical record, so later protocol changes appear only in the current MCP specification.